To get a C++ bot on Linux into a Zoom Video SDK session, the goal is an `IZoomVideoSDKSession*`, and the last of four calls returns it:

```cpp
IZoomVideoSDKSession* session = sdk->joinSession(ctx);
```

Here `ctx` is a `ZoomVideoSDKSessionContext`. Three steps come first, in order. `IZoomVideoSDK* sdk = CreateZoomVideoSDKObj();` creates the SDK, `sdk->initialize(init_params)` takes a `ZoomVideoSDKInitParams`, and `sdk->addListener(myDelegate)` registers a delegate. This sequence is the quick start of `video-sdk/linux`, a skill in the Zoom plugin in anthropics/knowledge-work-plugins.